**Briefing: Planning a Background Removal Feature on the Zoom Windows Meeting SDK**

**What it enables.** Alpha channel mode adds a mask for removing participant backgrounds to raw video frames, and it requires being the meeting host with a raw streaming token. The raw video capture guide in the Zoom plugin for Claude, published in Anthropic's knowledge-work-plugins repository, sees four applications. Video compositing layers participants over other content. A green screen alternative removes backgrounds with no physical green screen. Mixed reality renders participants in 3D virtual environments, and custom virtual backgrounds put custom scenes behind them.

**What must be true for frames to arrive.** All four applications work on raw frames, and the guide's checklist for missing frames includes these conditions:

- The SDK user is host or co-host, or has been granted permission.
- The target user ID is not 0 and appears in the participant list.
- That user's video is turned on.
- The subscription names `RAW_DATA_TYPE_VIDEO`.
- The renderer delegate, the object that receives frames, implements `onRawDataFrameReceived()` correctly.

**How to structure the code.** The guide recommends that the frame callback copy the frame and return immediately:

```cpp
void onRawDataFrameReceived(YUVRawDataI420* data) {
    Frame copy;
    copy.width = data->GetStreamWidth();
    copy.height = data->GetStreamHeight();
    memcpy(copy.buffer, data->GetYBuffer(), data->GetBufferLen());
    frameQueue.enqueue(copy);  // Let separate thread process
}
```

Width and height come from `GetStreamWidth()` and `GetStreamHeight()`. The copy begins at `GetYBuffer()` and runs for `GetBufferLen()` bytes, and a separate thread processes whatever is placed on the queue. The mask itself is reached through other methods, `GetAlphaBuffer()` and `GetAlphaBufferLen()`, which this snippet does not call.